**IPv6 in the sandbox**

"IPv6 in the sandbox" is a Claude for Government setting added in release 2026.09.10.1 under Config > Access and models. It exists at the tenant, organization, and group levels and is off by default. When it is on, Claude Desktop on macOS and Windows lets tools in its sandbox reach IPv6-only hosts during Cowork tasks. The release noted that this takes effect once a Claude Desktop release that supports the setting is available.